Renovation contractors use an estimating tool that builds itemized quotes with Claude Opus 5.6, and big jobs sometimes die midway with a closed connection. The developer traces it to a gateway that drops any connection silent for 20 seconds.

That limit is too short for streaming structured outputs on the Claude API, where schema-conforming output arrives in pieces. The stream can pause for a long time. During a long pause the API sends `ping` events, but they can be 30 seconds apart, so a 20-second idle limit can fire between two pings.

Idle timeouts should be set higher than 30 seconds, which here means raising the gateway's limit and checking the client's as well. Once the stream finishes, the tool checks the stop reason in the `message_delta` event before it uses the quote.